**One call order for any Zoom web video feature**

To implement any feature of the Zoom Video SDK for Web, a developer can rely on a single order of calls. `ZoomVideo.createClient()` comes first, followed by `await client.init(language, dependentAssets, options)` and `await client.join(topic, signature, userName, password)`. Once joining is done, and never earlier, `client.getMediaStream()` supplies the stream. Feature calls such as `await stream.startVideo()` and listeners registered with `client.on('event', handler)` come last. The partner-built Zoom plugin in Anthropic's knowledge-work-plugins repository teaches this order in its video-sdk skill under the name "The Universal 5-Step Pattern".